A second-year associate at a boutique bank is preparing to sell a family-owned packaging company. She needs a short marketing summary, the long offering document, a letter explaining the bidding steps and a list of likely acquirers. So far she has been copying old deal files and rewriting them by hand.

The investment banking plugin, an add-on among Anthropic's open-source financial services plugins for Claude, covers this set of tasks. It drafts CIMs (confidential information memorandums), teasers and process letters. It also builds buyer lists, runs merger models and creates strip profiles. To use it, she needs the Financial Services marketplace in Claude. From the Plugins page she adds the financial analysis core plugin first, because the add-ons rely on its shared tools and data connectors, and then adds investment banking. Qualified professionals should review the AI-generated analysis before it informs any decision.